**Why editing only the SAML attribute doesn't fix Claude access**

An admin who corrects the SAML single sign-on attributes in OneLogin and stops there leaves the SCIM provisioning parameters as they were, so Claude can still receive two different emails. The two configurations are independent and both need a change. In an Enterprise plan or Console organization using SCIM, the complete repair edits the email parameter on the Parameters tab and the email attribute on the SSO tab (or Parameters for SAML attributes), sets both to the Email field, and saves with "Save." A full provisioning re-sync comes next.